**Daily Claude API costs in US dollars**

To see how much an organization spent on the Claude API day by day, a client can ask for a report of costs in USD that is aggregated into daily buckets. The request is a `GET` on the path below, which sits among the beta Organization endpoints. Its name is Get Cost Report, and Anthropic's documentation marks it as Legacy.

```
GET /v1/organizations/cost_report
```